Analysts in Keiko's security operations center spend their shifts in CrowdStrike Falcon. Anything suspicious in the company's Claude account is invisible from there, so it gets checked late or not at all.

CrowdStrike built an integration with the Claude Compliance API that brings Claude activity into the Falcon platform. It delivers real-time visibility, detection and automated response through Falcon Next-Gen SIEM and CrowdStrike's Agentic SOAR. CrowdStrike's plan to extend protection with Falcon AIDR and Falcon Shield, to continuously detect, govern and secure AI usage at scale, is a future addition, so Keiko should not count on it in today's design.

The Compliance API is available to Claude Enterprise plans and Claude Platform customers. On Claude Enterprise, the Primary Owner enables it in Organization settings > API, a key is created, and the CrowdStrike setup guide completes the job.